`JsonOutputFormat.Schema.builder()` constructs a raw JSON schema in the Claude Java SDK for structured outputs, the feature that makes Claude's response follow a schema sent with the request. Each schema key is added by one call to `.putAdditionalProperty(key, JsonValue.from(value))`, and `.build()` finishes the object. `JsonValue` is imported from `com.anthropic.core`, and `JsonOutputFormat` from `com.anthropic.models.messages`.

```java
JsonOutputFormat.Schema schema = JsonOutputFormat.Schema.builder()
    .putAdditionalProperty("type", JsonValue.from("object"))
    .putAdditionalProperty("properties", JsonValue.from(Map.of("name", Map.of("type", "string"))))
    .putAdditionalProperty("required", JsonValue.from(List.of("name")))
    .putAdditionalProperty("additionalProperties", JsonValue.from(false))
    .build();
```